Sessions can go missing from a Compliance API export if a paused listing of local sessions is resumed with a stale token: a list page token past 24 hours is accepted, yet it is checked against the retention boundary as it stands now. A safer plan is to restart later without `page`, or to narrow `created_at` until the listing succeeds and fetch the omitted range on a subsequent run. These are the two fixes for the list endpoint's 503 saying it "cannot currently evaluate retention overrides for this page."